Marta runs platform engineering at a logistics firm. The company stopped using an old CI system months ago, yet her Anthropic organization still lists that system's identity provider as a trusted one, and she wants to retire the entry.

In the Claude API, such an entry is a federation issuer, an external OIDC identity provider that the organization has registered. The Archive Federation Issuer endpoint retires it:

```
POST /v1/organizations/federation_issuers/{federation_issuer_id}/archive
```

Marta puts the issuer's ID in place of `{federation_issuer_id}` and sends a POST request. The call needs an OAuth access token with the `org:admin` scope, because Admin API keys are not accepted. It is rejected with HTTP 400 while any live (non-archived) federation rule still references the issuer.